**Worked Example: From a Model Name to a Retrieval Application with GoodMem**

A developer wants an AI agent to search a set of project documents by meaning. She installs GoodMem, a plugin from the Claude plugin marketplace whose purpose is memory infrastructure for AI agents: storage, retrieval and semantic search over vector embeddings, the numeric representations of content that make search by meaning possible. Embedders, spaces and memories are managed in natural language through its Python SDK and MCP (Model Context Protocol) tools.

**Choosing a model.** She needs an embedder, the model that produces embeddings, and names one by its identifier. GoodMem's built-in registry auto-infers provider types, endpoints and dimensionality from a model identifier, a feature that its listing credits with reducing manual setup. Of the registry's 79 models, 29 are embedders, 34 are LLMs and 16 are rerankers, which reorder search results.

**Working directly.** In the plugin's first usage mode, she states each operation in plain language. As the listing describes it, Claude invokes the underlying MCP tools to create the embedder, manage a memory space, store her documents and run semantic searches.

**Moving to code.** Later she wants a full application, so she turns to the second usage mode and asks Claude to generate Python scripts with the GoodMem SDK. The listing presents this mode as the way to build complete RAG (retrieval-augmented generation) pipelines and retrieval applications.